A key such as `Fairview_2026-08-31` joins a site name to a production date, while `Fairview_NCR-2026-0141` joins a site name to an NCR reference. The date form, `<site>_<YYYY-MM-DD>`, identifies records in the `pulse_days` collection under the contract `contracts/pulse-day-record.md`. The NCR form, `<site>_<ncr_ref>`, identifies records in the `ncrs` collection under `contracts/quality-register-record.md`. Both collections sit in the dashboard artifact's database and belong to the live dashboards of the Claude for Manufacturing plugin.